**Elicitation requests that Claude can't show**

An elicitation request is a form or link that a remote Model Context Protocol (MCP) server sends to get the person's input. On specification version 2026-07-28, Claude can't always show one, and the server then sees one of these:

- No `elicitation` capability on the call
- `cancel` or `decline` at once
- `cancel` when the tool call times out
- No second call

Claude can also cancel a request without showing it when earlier requests went unanswered while Claude answered the same message from the person.